**Following a Slack channel through its life in Claude Tag**

From setup to removal, a Slack channel or workspace in Claude Tag can be traced in the Activity Feed while the Compliance API is on. Setup shows up as `ccr_agent_created`, and setup together with the tie to its Slack IDs shows up as `ccr_agent_slack_binding_created`. A changed setting is logged as `ccr_agent_updated`. Removal is logged as `ccr_agent_deleted`. The Claude Tag API that can make these changes is a beta open only to Claude Enterprise organizations.